**Input tokens went up after a tool search, but `server_tool_use` shows nothing for it. Bug?**

*Claude API. The response clearly has a search in it, and it loaded three tools.*

That is the expected accounting. The tool search tool is not metered as a separate server tool, so the response's `usage.server_tool_use` object contains no field for it, even when a search ran. What you do see is the effect of the search: the three tool definitions it brought into the context are counted as input tokens, exactly like definitions you had sent without deferring them. To follow what tool search consumes, look at your input token counts. There is no search counter in `usage` to read.